**Using Covered Models with zero data retention through EFS**

An organization may want zero data retention while calling Claude Opus 5.6 or the 5, 5.1 and 5.2 versions of Claude Fable and Claude Mythos, the Covered Models that normally need 30-day retention. One Claude API arrangement allows this for organizations that qualify and complete its setup. It has a firm restriction: workspaces that use it must not receive protected health information (PHI), since it isn't covered under a Business Associate Agreement. The arrangement is Enterprise Frontier Safeguards (EFS ZDR), which is in beta.